**Five misconceptions about paused and denied tool calls in Managed Agents (Java)**

Tool call events in a Managed Agents session carry an `evaluated_permission` value. The value `ask` means that the call awaits the client's decision, and `deny` means that it was refused. A custom tool is one that the client application runs itself. These five beliefs lead to wrong Java clients.

**"Idle means finished."** `event.isSessionStatusIdle()` alone does not justify leaving the stream loop. The stop reason decides:

```java
if (event.isSessionStatusIdle()) {
    if (!event.asSessionStatusIdle().stopReason().isRequiresAction()) break;
}
```

The client stays connected on `requires_action` and exits on anything else.

**"The idle branch is where approvals go."** A `requires_action` idle event only tells the client to keep streaming. Each paused call gets its answer where the loop handles that call's own event, and this placement does not change after a reconnect.

**"Whatever is in the history has been dealt with."** The past events returned by `client.beta().sessions().events().list(session.id()).autoPager()` may include an `ask` call with no matching confirmation and no result. That call is still open. A client that rejoins the session answers it like any paused call seen live.

**"A custom tool can run as soon as its event shows up."** The `evaluated_permission` on the event has to be read before anything else. If it is `ask`, confirmation comes first and execution second.

**"A denied call should at least receive an error message."** It receives nothing. For a custom tool call evaluated as `deny`, the client neither executes the tool nor sends any answer to the session.